# Design note: placing browser state across batches and failures

An executor for Claude's browser use tool (`browser_toolset_20260801`, Messages API) may receive a batch, meaning several browser calls in one turn, and any of them can fail. This note settles which `tool_result` carries the `browser_state` block, which holds the full `tabs` inventory and an optional `state_changes` list of side effects.

**Attribute changes to their call.** Within a batch, the block goes on the result of the call during which the change took place. Saving everything for the final result breaks that rule.

**Treat tab-management calls separately.** Each successful `new_tab`, `switch_tab`, `close_tab` or `list_tabs` result needs a block of its own, even if an earlier result in the turn described the same state. For other members the block may be omitted; send it when tabs opened or closed, the active tab moved, a title or URL changed, or `state_changes` has content. List every open tab each time, never just the differences.

**Keep state off errors.** A result with `is_error: true` has no `browser_state` and therefore no `state_changes`. The two kinds of side effect recover differently:

| Happened during a failed call | What the next successful result does |
| --- | --- |
| A tab opened | Lists it in `tabs`, with no `tab_opened` entry |
| A download event occurred | Reports the event in `state_changes` |

The executor therefore needs a queue of unreported download events, while tabs need nothing beyond an accurate inventory.

**Drain the queue once.** `state_changes` records events and is not a running list of active downloads, so a reported event is removed from the queue. A block also allows at most one entry for any `download_id`, the identifier that the application assigns to a download. A file that starts and finishes inside a single call is reported only as `download_completed`.